A staff scientist at a small biotech company is unsure how to phrase a request to Claude about a project she has doubts about. She wonders whether plain words are enough.

They match what the scientific-problem-selection skill expects. The skill is in the bio-research plugin of Anthropic's anthropics/knowledge-work-plugins repository. Its description says to use it when users ask to pitch a new research idea, work through a project problem, evaluate project risks, plan research strategy, navigate decision trees, or get help choosing what scientific problem to work on.

The description lists five typical requests: "I have an idea for a project", "I'm stuck on my research", "help me evaluate this project", "what should I work on" and "I need strategic advice about my research". For her doubts, "help me evaluate this project" is the closest fit.